**What an Agent Skill is**

Agent Skills are modular capabilities that extend what Claude can do. A single Skill bundles instructions, metadata and, optionally, resources such as scripts and templates, and Claude draws on that bundle automatically whenever it is relevant to the request at hand.

Skills are reusable and live on a filesystem. What they carry is domain-specific expertise: the workflows, the context and the best practices of a particular kind of work. Supplying that expertise is how a general-purpose agent becomes a specialist.

The filesystem is literal. Claude operates in a virtual machine with filesystem access, and Skills use that environment to offer capabilities that prompts alone cannot provide. Each Skill exists as a directory holding instructions, executable code and reference materials. A useful comparison is the onboarding guide a team prepares for a new colleague, since a Skill's directory is organized in the same manner.

A prompt is a conversation-level instruction suited to a one-off task. Guidance needed in many conversations would have to be restated in each of them if it lived only in prompts. A Skill loads on demand, which removes that repetition.

Three benefits follow from this design. The first is specialization: Claude's capabilities can be tailored to tasks in a given domain. The second is reduced repetition, because a Skill is created once and then used automatically. The third is composition: several Skills can be combined to handle a complex task with multiple steps.